Claude Sonnet and Claude Opus have distinct roles in Anthropic's suggested guidance for Claude Enterprise users. Sonnet is presented as the model for everyday work: fast, highly capable, and designed for well-scoped tasks such as writing, analysis and Q&A. Opus is presented as the model for harder, more complex work, including coding and agentic tasks. Users are told to reach for Opus on a genuinely complex multi-step problem, or whenever quality matters more than speed.